**Where are agents and sessions on the Anthropic PHP client? I looked for them directly on `$client`.**

Go one level down, through `beta`. The PHP SDK places the Claude Managed Agents resources under the client's `beta` property, and each of these three has a `create` method:

- `$client->beta->agents` for agents, which hold the model, system prompt and tools
- `$client->beta->environments` for environments, whose IDs look like `env_...`
- `$client->beta->sessions` for sessions, which need an existing agent

The client itself comes from `use Anthropic\Client;` and `$client = new Client();`. Stick to PHP method and argument names you can confirm for this SDK, and don't infer them from cURL requests or from another language's SDK.